**Q: Can our sales reps run NDAs through the Commercial Counsel plugin themselves, and what does a green result mean for them?**

They can. NDA triage in the Commercial Counsel plugin of Anthropic's claude-for-legal repository is built for self-serve use by non-lawyers, and the plugin's README lists Sales / BD as people who use it before pinging legal. The nda-review skill sorts each NDA as GREEN, YELLOW or RED so that legal only reads the ones that need it. A GREEN result means "route to signature." The limit to know is that the triage does not negotiate: it classifies the NDA and does not bargain over its terms.